`aws-external-anthropic.amazonaws.com` is the service principal that an IAM role must trust before Claude Managed Agents scheduled deployments (beta) can use the role on Claude Platform on AWS, where each run creates its session as that role. The trust policy allows this principal to call `sts:AssumeRole` and `sts:SetSourceIdentity`. Separately, the role's own permissions must allow three actions:

- `aws-external-anthropic:CreateSession`
- `sts:GetWebIdentityToken`
- `sts:TagGetWebIdentityToken`